**The Plugins API and Compliance Access Keys**

The Plugins API is the part of Anthropic's Admin API that covers a Claude Enterprise organization's plugins and plugin marketplaces. It is not part of the Compliance API. A Compliance Access Key (`sk-ant-api01-...`), the key type that authenticates Compliance API calls, can nonetheless call the Plugins API's read endpoints directly. Two conditions apply: the Compliance API must be turned on, and the key must carry the `read:compliance_org_data` scope.